AWS customers who want to build autonomous agents with Claude, and who want AWS to manage both the infrastructure and the data processing, gained an option when Anthropic announced a public preview for Amazon Bedrock. The offering is called Claude Managed Agents for Amazon Bedrock. It sits beside Claude Platform on AWS as an additional route for AWS customers to use Claude Managed Agents, the set of composable APIs for deploying agents at scale.